**Who a federated token acts as**

A token minted by a Claude API federation rule acts as an identity that the rule specifies. For a newly created rule, the only kind of identity currently possible is a service account, written with `"type": "service_account"` and a `service_account_id`. When the rule comes back in a beta API response as a `BetaFederationRule`, look at the `type` value first and read the remaining fields afterward. The field holding this identity, in both the create request and the response, is `target`.